**Q: Checking my reading of the Zoom plugin's Windows Video SDK example: if `SubscribeToUser()` runs twice for the same participant, the second call does nothing?**

That's correct, provided the user still has an entry in `m_userWindows`, the map from each remote user to their video window. In this example from anthropics/knowledge-work-plugins, `VideoCanvasManager::SubscribeToUser()` returns without subscribing in three cases: the user pointer is null, the user is already in that map, or the user's video is not on. For the video check, it gets an `IZoomVideoSDKRawDataPipe*` from `user->GetVideoPipe()` and tests `getVideoStatus().isOn`. A null pipe also causes a return.

```cpp
if (!user) return;

if (m_userWindows.find(user) != m_userWindows.end()) {
    return;
}

IZoomVideoSDKRawDataPipe* pipe = user->GetVideoPipe();
if (!pipe || !pipe->getVideoStatus().isOn) {
    return;
}
```